Scope, in workload authorization grants (beta, the way a self-hosted Claude Managed Agents server gets an OAuth token per agent), is by default open to choice by any caller with a role on the server. Those callers can create agents and vaults, and through them choose the scope. The limits therefore come from the authorization server. A rule there that is wider than one agent admits other agents as well.